The response field `stop_sequence` in the Claude Messages API identifies which of the request's custom `stop_sequences` fired. Read it when the separate `stop_reason` field equals `"stop_sequence"`, the value meaning that Claude emitted one of those strings. With the Python SDK:

```python
client = anthropic.Anthropic()
response = client.messages.create(
    model="claude-opus-5-6",
    max_tokens=1024,
    stop_sequences=["END", "STOP"],
    messages=[{"role": "user", "content": "Generate text until you say END"}],
)
if response.stop_reason == "stop_sequence":
    print(response.stop_sequence)
```